# Test plan: a Python wrapper around Claude Managed Agents sessions

This plan covers an in-house wrapper over the Python SDK for Claude Managed Agents (beta). The fixture is one agent with three sessions, at least one of them created with a budget.

## Paging

Setting `limit` to 1 spreads the three sessions over several pages.

```python
first_page = client.beta.sessions.list(limit=1, agent_id=agent.id)
assert first_page.prev_page is None

second_page = client.beta.sessions.list(
    limit=1, agent_id=agent.id, page=first_page.next_page
)
previous_page = client.beta.sessions.list(
    limit=1, agent_id=agent.id, page=second_page.prev_page
)
assert previous_page.data[0].id == first_page.data[0].id
```

- Forward and backward moves both pass their cursor through `page`.
- The last page has a `next_page` of `None`.
- The wrapper stores cursors untouched, since they are opaque.

## Changing parameters mid-traversal

- A different `limit` with an existing cursor succeeds.
- A different `order` with an existing cursor returns a 400 error.
- A `created_at` filter narrowed until it excludes the cursor's position returns a 400 error.

## Budget replacement

Amounts for `max_list_cost` are in cents ("500" is $5).

- A higher cap is accepted.
- A lower cap that remains above the consumed list cost is accepted.
- A cap exactly equal to the consumed list cost is not accepted.

## Ending a busy session

- Archiving a `running` session is refused, and so is deleting one.
- After a lone `user.interrupt` event and a wait for `idle`, each operation can proceed. Use a session with no open workflow run for this case, because an open run can still cause a 400 error.